Developers on Nkechi's platform team complain that Claude Code pauses around tool calls. The team runs several hooks, and she has been adding timestamps to each script to find the slow one. She also suspects that one guard script crashes without anyone noticing.

Claude Code 2.1.359 (January 5, 2027) added help for both problems. The `hook_execution_complete` OpenTelemetry event gained `hook_durations`, which shows how long each hook took. Nkechi can read that value in her telemetry and remove the hand-made timing.

For the crashing script, the release added a warning in Claude Desktop and VS Code when a `PreToolUse` hook, one that runs before a tool call, ends with an error and so doesn't block the tool call. Teammates who see the warning in those apps know that the guard failed and didn't stop the call.